**Studying how to give Claude tools through the API**

Developers who want Claude to work with tools can follow a sequence of lessons that moves from tool functions and tool schemas to handling message blocks and sending tool results. From there it covers multi-turn conversations with tools, the use of multiple tools, and fine grained tool calling. Two specific tools, the text edit tool and the web search tool, have a lesson each. Claude Academy collects these lessons in "Tool use with Claude", within its course "Building with the Claude API".